A marketing coordinator on a Claude Team plan connected a campaign-calendar connector and left it on. The vendor says its app should be available on the **Artifacts** page, but she sees no tile and no message explaining why.

Her own settings may be fine while her company's are the obstacle. The vendor's app relies on a global entry point, a mark on a connector tool that lets Claude list an MCP App for direct opening. On Team and Enterprise plans, Claude doesn't list the app when the organization has set the marked tool to **Blocked**, and the same holds when the whole connector is **Blocked**. She should have someone check both organization-level settings, since either one alone is enough to keep the app off the page.